Regular requests to the Claude API that run no inference and lack the session, agent, and environment ID headers (the three `anthropic-managed-agents-*` headers) are expected from a self-hosted Claude Managed Agents server that uses the Claude API as its inference provider. With them, the server verifies that its credential for model calls is valid. The first goes out when the server starts, and by default another follows every 60 seconds. The setting that alters this spacing is `health.check_interval`.